**Do custom roles stack on top of Admin for Security posture?**

*One of our people has the Admin role type in claude.ai. I figured adding her group to a custom role with Security posture permissions would simply add to what she already has. Will it?*

It won't. A custom role grants access to the Security posture page (the one headed **Security Center**) only when the member's role type on the Members page is **Custom**. For someone whose role type is anything else, such as **User** or **Admin**, custom roles give no access to that page, whatever the role's **Security posture** row says. Check the Members page before you rely on a group assignment: her role type needs to read **Custom** for the custom role's **Can view** or **Can manage** setting to apply to her.